Creating a new workspace on the **Enterprise Frontier Safeguards** card is how a Claude Models on Google Cloud (Anthropic managed) organization picks up Enterprise Frontier Safeguards (EFS, in beta) again after one particular exit. Consider an admin who moved a workspace off the company's own bucket in the Claude Console and later wants EFS back. The new-workspace route applies if the admin made that move with the card for Legacy Zero Data Retention, labeled **Legacy ZDR**, which removes a workspace from EFS.